**Why Automatically approve is unavailable in Cowork**

A member of a Claude for Government organization who cannot choose **Automatically approve** in Cowork is seeing the default, and Cowork has no bypass-permissions mode as an alternative. The same default keeps members from this mode in Claude Desktop's Code sessions and in the Claude Code command-line tool. All three open up when an administrator goes to the Config page and selects **Allowed** for the **Auto mode** setting.